**Counting or batching a conversation that lives in a thread**

To measure the tokens in a conversation that the Claude API holds as a message thread (beta), pass all of its messages, plus `system` and `tools`, to token counting. Referring to the thread doesn't work there, and the request fails with status 400. Message Batches can't use a thread either, but the failure shows up elsewhere: the item finishes as an `invalid_request_error` in the batch results. In both cases the field to leave out is `thread`.